**Five minutes or one hour: placing a prompt cache breakpoint**

Prompt cache breakpoints in the Claude Messages API can live for 5 minutes or for 1 hour. Leaving the time-to-live unspecified gives the 5-minute default, which can also be written as `"5m"`; one hour is requested with `"1h"`. The value goes in `ttl`, next to `type: "ephemeral"`, inside an object attached to the content block where the breakpoint belongs. That object is the block's `cache_control` field:

```json
"cache_control": {"type": "ephemeral", "ttl": "5m"}
```